Up to 200 distinct plugin IDs fit in a request that gives a Claude Tag Bundle a plugin it doesn't yet hold. Sending 201 or more in such a request to the Claude Tag API (beta, Claude Enterprise organizations only) fails with `400` and the code `plugin_limit_exceeded`. A longer list isn't frozen, though. If a Bundle has 230 plugins, for example, the API accepts those same 230 IDs again, or a shorter list of 210 taken from them.